**Q: What would I actually type to Claude once the Moda plugin is connected? Any starter ideas?**

Moda's listing in the Claude marketplace suggests three prompts to try:

- "Turn this sales call into a follow-up deck"
- "Make three Meta ad concepts in our brand"
- "Create a one-page PDF from this brief"

Each one points at a different kind of output: a presentation, a set of ads, and a single-page document. Two of them start from material you already have, a sales call in the first case and a brief in the third. The second asks for several concepts at once and refers to "our brand," which lines up with the setup step in which you add your brand after connecting Moda.